Giving a custom role the full set of an Owner's admin permissions on a Claude Enterprise plan happens in the role editor. You must be an Owner, a Primary Owner, or hold a custom role that can manage Identity & Access. From Organization settings > Roles, either select an existing role or start a new one with "Add role." The switch to enable sits on the Permissions tab and is named Owner access, a beta permission. Finish with "Save role."